Two gaps in the evidence for a same-stack uplift have the same remedy in the Code Modernization plugin for Claude Code. A hand-typed baseline has to be measured again, and a silent delta that no test names needs a characterization test. When `modernize-verify` finds either one behind a PARTLY PROVEN or NOT PROVEN verdict, Claude is told to direct the user to the uplift command, whose Step 4 re-measures the baseline and which supplies the missing test:

```
/code-modernization:modernize-uplift $system
```

The `$system` argument is the system's name.